**The legal-process rule in Anthropic's government request policy**

Anthropic's policy on governmental requests bars the disclosure of information about customers or end users of its services unless the request comes through valid legal process. One exception to that requirement is stated. Anthropic will disclose without such process if it believes an emergency exists that may result in imminent physical harm or death, and that handing over the information without delay may avert that emergency.